`/opt/pw-browsers` is the directory that Playwright, the browser automation library, is pointed at in a cloud sandbox of Claude Managed Agents (beta). The sandbox, an Anthropic-managed Linux container, assigns that directory to the variable `PLAYWRIGHT_BROWSERS_PATH`, and Chromium sits beneath it at `/opt/pw-browsers/chromium`. As a result, the pre-installed Playwright packages locate the browser without configuration. Two details matter in practice: Chromium is not on `PATH`, and the Python package is installed for the `python3` interpreter.